On a game studio's repository, Claude keeps flagging a pattern that the team uses on purpose. Ravi has replied with the same explanation on five pull requests and resolves the thread by hand each time.

Replies and resolves deal with one finding at a time. For a lasting change, Code Review, the managed service in which Claude reviews GitHub pull requests, is customized with two files: `REVIEW.md` and `CLAUDE.md`. They change what Claude flags in the repository's pull requests.

When the same kind of finding keeps coming back, the step to take is to ask a maintainer to add a rule to `REVIEW.md`. Ravi does that for the team's pattern. When reviews run and how thorough they are is a separate matter, which an Owner or Claude Ship admin controls for each repository.